A teammate told Rosa, a product designer who prototypes in the Claude Code Desktop app, to run `/config` and pick shorter replies from the menu that appears. She ran it and landed on a settings screen instead.

The advice applies to the terminal. In the Desktop app, `/config` opens **Settings > Code** or **Settings > Claude Code** rather than a menu. The feature she's after is an output style, the instructions that control Claude's tone and response format for a whole session, and in the Desktop app it is set through the `outputStyle` field in a settings file. One option is `.claude/settings.local.json`, the same file that the terminal menu writes:

```json
{
  "outputStyle": "Concise"
}
```

The value has to match the letter case of the style's name, so she writes `Concise` with a capital C.